Regular expressions in a small sales CRM pull names and addresses out of inbound emails, and they break whenever a prospect writes differently. The developer wants four values each time: who wrote, their address, which plan they like, and whether they asked for a demo.

Structured outputs on the Claude API make Claude's response follow a JSON schema passed in `output_config.format`. A typical raw schema for this job has four top-level keys:

```json
{
  "type": "object",
  "properties": {
    "name": {"type": "string"},
    "email": {"type": "string"},
    "plan_interest": {"type": "string"},
    "demo_requested": {"type": "boolean"}
  },
  "required": ["name", "email", "plan_interest", "demo_requested"],
  "additionalProperties": false
}
```

Three properties are strings and `demo_requested` is a boolean. The `required` list names all four, and `additionalProperties` is `false`, as it should be on every object. An example result from Claude Opus 5.6 for an email from John Smith is `{"name":"John Smith","email":"john@example.com","plan_interest":"Enterprise","demo_requested":true}`.